**If I switch off the telemetry that Claude Desktop on 3P sends to Anthropic, do I also lose a way to see session activity myself?**

No, the two are separate paths. Claude Desktop on third-party (3P), the deployment that uses your configured inference provider such as Amazon Bedrock or Google Cloud's Agent Platform, can export session activity to an OpenTelemetry collector that your organization runs. That export works independently of what the app sends to Anthropic.

The two paths also start from opposite defaults. Crash reports and product analytics go to Anthropic by default, and you can turn them off in managed configuration. The OpenTelemetry export stays off until you set it up. Whichever way you set the Anthropic-bound telemetry, you can still send session activity to your own collector.